A bootcamp graduate named Sam wants Claude to notice type errors in a TypeScript project and installs a code intelligence plugin in Claude Code. Sam assumes the install brought everything along, yet Claude isn't seeing any diagnostics.

A code intelligence plugin connects Claude Code to a language server, the program that produces those diagnostics. The language server binary is something you install separately from the plugin. Claude Code spawns it by command name from your `PATH`, so the binary has to be both installed and reachable by name.

Sam checks from the terminal used to start `claude`:

```shell
which typescript-language-server
```

If the command finds nothing, Claude Code can't launch the server either. Sam installs the binary, confirms it's on that terminal's `PATH`, and starts a new Claude Code session.